**Q: I normally log in to Claude with my company's SSO, but Claude Academy shows my personal account, and my enrollments seem to live there. How do I get my learning counted under the company?**

Claude Academy ties your learning to the Claude account, and the organization inside it, that was active when you authorized Academy. If that was your personal account, your enrollments were recorded there, and they and your progress stay on that account.

For company-attributed learning from now on, sign out of claude.ai, sign back in through your company's single sign-on (SSO), and re-authorize Academy. Existing courses on the personal account can be moved to the organization only if that account uses the same email address as your company sign-in.